Before implementing a call to a Zoom Healthcare API endpoint such as `PATCH /clinical_notes/notes/{noteId}`, a developer should look up the exact scopes on that operation's page in the Zoom API Hub. The reason is that Zoom defines scope names for each operation, and those names are frequently granular. This advice comes from `skills/rest-api/references/healthcare.md`, in the partner-built Zoom plugin for Claude that Anthropic's knowledge-work-plugins repository hosts.